**The `read` timeout in `anthropic.Timeout` for long server-tool calls (Python SDK)**

In the June 25, 2026 Claude Cookbook agentic search harness, `read=3600.0` raises the client's read timeout to 60 minutes. With server-side tools on the Messages API, one streamed call can spend many minutes executing tools in the sandbox before its first token arrives. When streaming, the read timeout is a ceiling per event and not for the whole response, so the larger value matters only for the gap before the first event.

```python
client = anthropic.Anthropic(
    max_retries=20,
    timeout=anthropic.Timeout(5.0, read=3600.0, write=600.0, pool=600.0),
)
```